**Measuring retrieval and final answers separately in a RAG system built on Claude**

A retrieval augmented generation (RAG) pipeline can be judged on two questions: did it find the right document chunks, and was the answer it generated correct? Anthropic's Claude Cookbook guide "Retrieval augmented generation" (July 2, 2024) measures each one independently in Python. Precision, recall, F1 score and Mean Reciprocal Rank describe the chunks alone and come from `evaluate_retrieval`. Correctness of the finished answer, which covers the whole pipeline from retrieval to generation, comes from a separate function named `evaluate_end_to_end`. A full end-to-end run can take a while and may hit rate limits, depending on usage tier.